**Why the batch binding gets overwritten while a Rust program waits**

A program waiting on Claude's Message Batches API needs up-to-date state on every check. Anthropic Rust SDK code gets it by replacing the batch value, so the variable is declared mutable when the batch is created:

```rust
let mut batch = batches.create(requests).await?;
// on each later check:
batch = batches.retrieve(&batch.id).await?;
```

Repeat the `retrieve` line, with a wait between calls, until the `processing_status` field of the refreshed value equals `MessageBatchProcessingStatus::Ended`, the status that marks a finished batch.